**The same deliverable written twice**

A request to rewrite a long report can end up producing much of the report two times: once as a draft during the model's thinking, and again as the visible answer. The developer sees added delay and more output tokens. This can happen with Claude Fable 5.1 when a single request asks for a long deliverable and runs at one of the effort levels where thinking can stretch out before the reply, namely `xhigh` and especially `max`.